On her first day, a contractor named Adaeze runs `/login` in Claude Code and enters her company credentials. The browser page then says "Sign-in could not be completed", and her terminal prints `Sign-in was denied in the browser.` She messages the IT desk.

That pair of messages means Claude apps gateway refused the sign-in during the callback, the step where the identity provider sends the browser back to `/oauth/callback`. The administrator can find the reason in two places: after `token exchange failed` in the gateway log, or in the `session.mint` audit event.

Here the log reads `user is not a member of an allowed group`. The administrator adds Adaeze to one of the groups listed in `oidc.allowed_groups`, and she runs `/login` again. Other reasons, such as a rejected email domain, have different fixes.